A genealogy site generates family history narratives with Claude, and those requests have Resumable Messages turned on. Fatima finds a short loop in another part of the codebase that passes declined requests from one model to the next, and she considers pasting it in.

That loop doesn't cover her case. The simple pattern for refusals on the Claude API sends the same request to each model in order, such as `claude-haiku-5-5` and then `claude-sonnet-5-5`. It stops when `stop_reason` isn't `"refusal"` or when `stop_details.category` is `reasoning_extraction`. A refused request that turns on Resumable Messages follows a separate procedure, which Anthropic describes under "Refusals and fallback with Resumable Messages".

Fatima sorts the site's calls accordingly. The surname lookup chat, which doesn't use Resumable Messages, keeps the simple loop. The narrative generator gets its refusal handling from the separate procedure.